**Q: We bring our own certificates to our Claude Enterprise MCP tunnel. Do we still need to care about the connect token expiring, and where would I see the date?**

You do. The connect token expires under every certificate option for an MCP tunnel in Claude Enterprise: setup token, your own certificate authority (CA), or your own server certificate. Requests through the tunnel fail once the tunnel stack's connect token has expired.

The date is shown on the tunnel's page, which an Owner or Primary Owner opens from **Organization settings > Tunnels** in claude.ai. Set a reminder and replace the token before that date. Since a tunnel can hold several connect tokens, deploy the replacement before an Owner revokes the old one.